The Message Batches API has no update operation for a submitted batch. To change anything, cancel the current batch and submit a new one. Cancellation might not take effect immediately: the batch's `processing_status` first becomes `canceling` and later `ended`, and the batch might hold partial results for requests processed before the cancellation. In the Python SDK the first step looks like this:

```python
import anthropic

client = anthropic.Anthropic()

message_batch = client.messages.batches.cancel(
    "msgbatch_01HkcTjaV5uDC8jWR4ZsDV8d",
)
print(message_batch)
```